# Decision Guide: Should Your MCP Implementation Use This Feature?

SEP-2596 (created 2026-04-17) puts each feature of the Model Context Protocol (MCP) specification in one state only: Active, Deprecated or Removed. Find the state, then match it to your situation. The current MCP specification and its changelog are authoritative for requirements.

| Feature state | Your situation | What the policy expects |
| - | - | - |
| Active | Any implementation | Implement the feature according to its normative requirements. |
| Deprecated | New implementation | You SHOULD NOT adopt the feature. |
| Deprecated | Existing implementation | You SHOULD migrate before the earliest removal date. |
| Removed | Targeting the next Current revision | You MUST NOT depend on the feature. |

**How do I recognize each state?** An Active feature is in the Current revision and has no planned removal. A Deprecated feature is still specified, but it is scheduled to go and comes with a documented migration path. A Removed feature is already deleted from `draft` and will be missing from the next Current revision.

**I need the definition of a Removed feature.** Read the last revision that contained it. The feature stays documented in that Final revision, meaning a revision that a later one has superseded.

**I maintain an SDK that supports several revisions.** Removal from the specification does not force you to delete the feature. Releases that continue to support an earlier revision, in which the feature was Active or Deprecated, are not obliged to drop it. Your SDK's own revision-support policy sets that timeline.

**My SDK still exposes a Removed feature.** Its presence there is not permission to rely on it everywhere. The MUST NOT still applies to an implementation that targets the revision from which the feature is absent.